Marta runs a small agent that tidies up her team's repositories. She built it with the Claude Agent SDK, and she wants some of her own code to run at particular moments: just as the agent reaches for a tool, and again when it finishes working. So far she has been reading printed messages afterwards and reacting too late.

Hooks in the Claude Agent SDK are made for this. A hook is a callback function that runs her code in response to an agent event, such as a tool being called or execution stopping. Because the callback fires at these key execution points, Marta can intercept what the agent is doing and customize its behavior. She would register one hook on `PreToolUse` for tool call requests and another on `Stop` for the end of execution. Both events exist in the Python and TypeScript SDKs.